**"tail: short, then full — no verify answer"**

This note in a `/math-proof:siege` run marks one of two fallbacks guarding the SHORT proof tail of the math-proof plugin. In the short tail, the commit wave consists only of DIR/r3_verify.md, a query asking a worker to check the draft proof, where DIR is the run directory. If that verify-only wave ends, after its one re-run, with no DIR/r3_verify.answer.md, the run switches to the FULL tail from step (g), select, onward and writes the note above.